**`navigate` in the browser use tool**

`navigate` is a member tool of `browser_toolset_20260801`, the Claude API's browser use toolset, whose calls your application's executor runs in its own browser. It takes `url` and an optional `tab_id`, which defaults to the active tab. The `url` is an `http` or `https` address, or a history keyword: `"back"`, `"forward"` or `"reload"`. The executor treats an address without a scheme as `https://` and answers any other scheme with an error result. A successful call returns a short acknowledgment, plus a `browser_state` block when the tab's URL or title changed.

```json
{ "url": "back" }
```